Priya runs operations software for a small freight company. A colleague has already built a working server that exposes tools over the Model Context Protocol (MCP), and Priya's command-line app now needs to reach those tools. Her first idea is to copy the tool logic into her own app, because she can't see what connects the two programs.

The missing piece is an MCP client. In an MCP application, the client is the part that lets application code communicate with an MCP server and access its functionality. It acts as the bridge between the application logic and the server. Priya's app should use the client to ask which tools the server offers and to have the server execute one. In the Claude Academy course "Introduction to Model Context Protocol", this role belongs to the Python file `mcp_client.py`, built on the MCP Python SDK.